The vote on a Model Context Protocol (MCP) Specification Enhancement Proposal (SEP) is recorded and lasts seven calendar days. The sponsor opens it after the presentation and links the record from the SEP PR. It stays open for all seven days and must conclude before the soft freeze date, which ends the release cycle's review window. A vote that cannot conclude before the window closes is deferred to the next window.